A construction scheduling startup has an agent helping on a project that spans many weeks. Olu, the developer responsible, pastes a growing summary into each new session, and the summary is crowding out the actual work.

Anthropic's memory tool on the Claude Developer Platform is designed for this kind of continuity. It lets Claude keep information in files in a memory directory outside the context window, and those files persist across conversations. Anthropic lists three things this allows agents to do: build up knowledge bases over time, maintain project state across sessions, and reference previous learnings.

All three work without the agent having to keep everything in context. Olu's agent can save the project's state to a memory file and consult it in a later session, so the full history does not need to occupy the window.